A failed prefix check is what follows when a request to a Claude model with preserved thinking alters anything that preceded a thinking block (reasoning returned from an earlier turn). That preceding content is `system`, `tools` and every earlier message. The request can then receive a 400 error with a message like this one:

```text
The block is bound to a different conversation
```

To pass the check, treat the conversation as append-only: add new content and leave the existing content untouched.